**Browse extensions: installing an extension your organization uploaded**

**Browse extensions** opens the extension directory in the Claude desktop app, where members on Team and Enterprise plans find desktop extensions (local MCP servers) that their organization uploaded. The steps, while signed in to claude.ai, are:

1. Go to **Settings > Desktop app** and select **Manage** next to **Extensions**. If the **Settings** menu has its own **Extensions** row, select that row instead.
2. Select **Browse extensions**.
3. Select the extension the organization uploaded.
4. Select **Install**, then confirm.